Pyvar Arch Observability is a plugin listed in the Claude marketplace on claude.com, where it carries the "Anthropic verified" mark. Its one-line description opens with the label "Arch", short for architecture, and then names five topics: Prometheus, Grafana, Sentry, Bandit and input validation security. The description reads in full: "Arch: Prometheus, Grafana, Sentry, Bandit, input validation security".